An auto-repair shop's parts assistant asks several distributors for availability and delivers their slow replies to Claude as they come in. Now and then a request fails with `` `tool_result` blocks must come before other content ``, and the maintainer wants a short routine for the dumped `messages` array.

The assistant uses async tools on the Claude Messages API, where a late result is a `tool_result` that follows a call's earlier running result. Find the late result, then look in two places for text or an image:

1. **The same `user` message.** If a mechanic's comment or photo sits above the result, move the message's `tool_result` blocks ahead of it.
2. **A `user` message directly before.** The API merges consecutive `user` messages, so its content counts. Move it after the results or drop it.

Where the content turns up decides which fix applies to this 400 error.